Hackathon organizers built a tool that groups their Claude API keys by workspace. Any key with no workspace listed went into a bucket called "Default," and an organization-wide key once landed there by mistake.

The mix-up comes from Claude API version `2023-06-01`, where the Admin API gives a key a `null` `workspace_id` in two cases: when it is scoped to the default workspace and when it is scoped to the organization. Version `2026-10-21` removes `workspace_id` from API keys, and the new `scope` field tells the two apart.

To rebuild the bucket:

1. Call List Workspaces with `include_default=true`.
2. Take the ID of the workspace named `"Default"`.
3. Compare each key's `scope.workspace_id` with that ID.

Organization-scoped keys have a `scope` of `{"type": "organization"}` with no `workspace_id`, so they no longer match.